**Four misreadings of the async tool loop in Python**

Async tools on the Claude Messages API let an application answer a slow call with a `tool_result` of `status: "running"` and supply the outcome later. The example Python loop, based on the docs tutorial "Build an async tool loop", corrects several assumptions carried over from ordinary tool loops.

**"`end_turn` means the task is done."** Claude has two ways to wait for a result: it calls the `wait` tool declared in `tools`, or it ends its turn. The loop handles each. After an ended turn with a call still running, it waits for a call to finish and sends the late results.

**"A wait call should always be held."** Holding means leaving the call unanswered. The loop does so under two conditions together: `wait` is the response's only call, and some call is running. The hold lasts until a running call finishes or the time limit passes, and then one message carries the wait answer and the late results. With nothing running, the answer is immediate. With another tool called alongside `wait`, every call is answered at once, because a hold would delay that tool's first result.

**"The loop can wait forever."** Claude's response can end the loop in three ways. Claude ends its turn with no call running. Claude ends its turn with a call running, and 30 minutes pass with none finishing. Or the response stops for some other reason, such as `max_tokens`, in which case it isn't stored in `messages`.

**"Default retries are enough."** The SDK retries a failed request 2 times by default. The loop's client allows up to 10, so a short API overload doesn't end the loop while a call is running.